**Worked Example: Looking Up a Django Question with the Dash Plugin**

A developer who keeps Django documentation in Dash, the API documentation browser for macOS, wants Claude to check how a feature is documented. Django is one of the 200+ docsets, meaning documentation sets, that the Claude marketplace listing says Dash supports, alongside others such as Python, PostgreSQL, React and Rust. With the Dash plugin added to Claude, the request can be handled using the plugin's four tools:

```
list_installed_docsets
search_documentation
load_documentation_page
enable_docset_fts
```

One reasonable path through them runs as follows. First, `list_installed_docsets` shows which docsets are present in the developer's Dash library, confirming whether Django is among them. Next, `search_documentation` looks for the topic across documentation and code snippets. When a result looks relevant, `load_documentation_page` brings in the complete documentation page so that Claude can read all of it. Should the developer want full-text search over the Django docset, `enable_docset_fts` switches it on for that specific docset.

Each tool name corresponds to a capability that the listing describes: listing installed docsets, searching, loading full pages and enabling full-text search for chosen docsets. The same sequence would apply to a question about Go, Docker or TypeScript, provided the matching docset is installed in the user's Dash library.